The end-to-end evaluation config in the Retrieval Augmented Generation (RAG) cookbook of Anthropic's claude-cookbooks repository, `promptfooconfig_end_to_end.yaml`, has 3 prompts, and each corresponds to a method. These prompts are functions. They are identical to the functions used in the notebook `guide.ipynb` with one exception: they return the prompt instead of calling the Claude API. Promptfoo then orchestrates calling the API and storing the results.